`/summarize`, a slash command of the research-agent demo in Anthropic's anthropics/claude-agent-sdk-demos repository, tells Claude to create two output files from the research notes:

```
files/reports/executive_summary_[timestamp].txt
files/reports/detailed_findings_[timestamp].txt
```

The first file is a 1-page summary, and the second holds the full analysis. Both are `.txt` files placed in `files/reports/`, with a timestamp in the name.